Kenya Hoang asks Claude to pull in web pages and read files from outside contributors, and she wanted to know what happens if one contains text written to take control of it. Anthropic describes prompt injection screening as part of Claude Code's auto mode, the setting in which a classifier reviews tool calls instead of prompting the user. When Claude pulls content from external sources, like web pages, file contents, or tool outputs, an API-side probe checks it for attempts to hijack Claude's behavior. If something looks like an injection attempt, a warning is added to Claude's context before the result is shared with the user. Anthropic lists this screening among recent features meant to make auto mode safer.